**Whose job is image sizing with the computer toolset: mine, the SDK's, or the API's?**

Yours. The computer toolset class, in beta in the Python and TypeScript SDKs, doesn't resize the images your driver returns. The `screenshot` and `zoom` tools each return a `BetaScreenshotResult`, which becomes one image block for Claude. If that image exceeds the limits of the model you're calling, the Claude API rejects it. So the driver, meaning the code you supply to operate the desktop, has to produce images that already fit within that model's limits before it hands them to the SDK.